A travel itinerary planner starts failing after being pointed at a different workspace. The Claude API answers 404 `not_found_error` with a message of the form ``Workspace `<uuid>` not found.`` The developer searches his configuration for the identifier in the message and finds nothing.

The search fails because this message identifies the workspace by its UUID, while his configuration holds the `wrkspc_` ID sent in the `anthropic-workspace-id` header. The error says that the header names a workspace outside the Developer API key's reach. He has these possibilities to check:

* The workspace doesn't exist.
* The key works only in some other workspace.
* The key is scoped to the organization, and its owner has no access to the named workspace.

Comparing the header's value with the **ID** column on the Claude Console's Workspaces page is a way to check the first one.